`GET /v1/organizations/usage_report/messages`, the Claude Admin API's legacy usage report, is the endpoint to call for today's token usage. Set `bucket_width=1h` or `bucket_width=1m`:

```
GET /v1/organizations/usage_report/messages?bucket_width=1h
```

The line shows only the width parameter. Data lags by about 30 minutes, and a bucket appears only after it has ended. With `1d`, the report stops at the last UTC midnight, so daily buckets show nothing for the current day.